When a project upgraded to the `anthropic` Python SDK 1.x can no longer import a byte-limit constant from `anthropic.lib.tools.agent_toolset`, the cause is a pure rename. Code written for 0.x asked for `READ_MAX_BYTES`, which 1.x removed. The module path stays as it was, and the identifier to use from 1.x on is `DEFAULT_MAX_FILE_BYTES`.

```python
from anthropic.lib.tools.agent_toolset import DEFAULT_MAX_FILE_BYTES
```